**Worked example: one workflow run, two budget pauses**

A Claude Managed Agents session (beta, `managed-agents-2026-04-01`) summarizes 300 reports through a dynamic workflow run, which the agent starts to spread many-piece work across threads. The budget amount is "500", in cents, so $5. The run's model requests count toward that budget and toward the session's usage. Run events carry no usage figures. Each thread of the run reports its own `usage` instead.

1. **Work proceeds.** The session reports `running`, even at moments when no thread is working, because a running run keeps it there. The only `session.status_idle` possible now has `requires_action`, sent when no thread is working and one waits on the client.
2. **The budget is reached.** Every open run pauses and stays open, and each one not already idle gets `workflow_run.status_idle`. Idle runs don't hold the session at `running`, so it can report `idle` with `budget_reached`. A run started during the pause by an in-flight model request might open with `workflow_run.status_idle` and no earlier `status_running`.
3. **The operator raises the budget.** The run gets `workflow_run.status_running`, as it would even with no thread at work. The session returns to `running` unless a call waits on the client. Removing the budget has the same effect. Neither can be relied on for a run the client's interrupt paused, which calls for a `user.message` asking the agent to resume.
4. **The budget is reached again.** A second `workflow_run.status_idle` arrives, since the two events alternate.
5. **The operator interrupts.** No run ends, and no extra `workflow_run.status_idle` follows because the run is already paused.
6. **Nobody returns.** A pause might not stop the run's lifetime from passing, so the run can end with `timeout_error`. Its `workflow_run.status_ended` comes with no `status_running` before it and closes the pause too.